**Worked example: two review cycles on a small repository**

This walk-through follows the Claude Cookbook's scheduled repository reviewer, an agent written with the Claude Agent SDK for Python, over a sample repository with two planted defects.

**Cycle one.** The code generates a review id with `f"review-{uuid.uuid4().hex[:8]}"` and places it in the prompt, which tells the agent to return it as `review_id`. The prompt requests correctness or security problems that can be pinned to a file and function, summarized in one or two sentences and numbered F1, F2 and onward. It defines the verdict as "concerns" when anything is reported and "ok" when the repository looks clean.

The recorded run took 10 turns, logged 3 denials, attempted `Glob`, `Read` and `StructuredOutput`, and ended with `subtype=success` and `VERDICT: concerns`. F1 said that `divide()` in `app/math_utils.py` lacks a zero-denominator guard. F2 said that `load_config()` in `app/config.py` prints the whole process environment. That is one finding per defect, though another run may split one defect into several.

**Between cycles.** One edit adds the zero guard to `app/math_utils.py`. Another creates `app/retry.py` with a loop that has no retry limit:

```python
import time

def fetch_with_retry(fetch):
    while True:
        try:
            return fetch()
        except ConnectionError:
            time.sleep(1)
```

**Cycle two.** The follow-up resumes the first session. Its structured reply includes `resolved`, the ids of earlier findings that no longer apply, and the zero-guard id is expected there. The config leak should remain among the findings, and the retry loop should arrive as a new one. Since cycle one never read `app/retry.py`, reporting it demonstrates a fresh look at the current repository.